After a textile mill narrowed its dye-recipe add-on to the four members of the lab group, a weaver noticed Claude still using it in the shop-floor Slack channel. The developer double-checked the setting, and it was saved correctly.

Installation settings aren't a dependable off switch in Slack. When a Claude Tag Bundle, which loads plugins into Claude's sessions in attached channels and workspaces, holds a plugin, that plugin can keep loading even though its settings limit it to a group of members. The same is true when the settings make it `not_available`.

Stopping it means removing it where it was added, including the Bundle's list: read the list with the Claude Tag API (beta, Claude Enterprise only) and send it back without that ID. The API can't add a group-limited plugin back afterward, and a running session might keep the plugin.